# What a tool search can match: a textbook overview for the Claude API

A deferred tool is useful only if Claude can find it, so it helps to know what the Claude API's tool search tool reads. Tool search, available on Claude 4.5 and later models, lets Claude look through a catalog of tool definitions and load only the relevant ones. Four kinds of text are searchable: the name of each tool, its description, the names of its arguments, and the descriptions of those arguments. This set is identical for both variants of the tool.

The variants differ in how Claude phrases a search. Each is enabled by one entry in the request's `tools` array:

```json
{"type": "tool_search_tool_regex_20251119", "name": "tool_search_tool_regex"}
```

```json
{"type": "tool_search_tool_bm25_20251119", "name": "tool_search_tool_bm25"}
```

Under the regex entry, a search is a regular expression in the dialect of Python's `re.search()`, and it is not a natural language query. Letter case is ignored during matching, and a pattern can be no longer than 200 characters. Three typical patterns show the range:

| Pattern | What it finds |
|---|---|
| `"weather"` | Tools whose name or description contains "weather" |
| `"get_.*_data"` | Names such as `get_user_data` and `get_weather_data` |
| `"database.*query\|query.*database"` | The two words in either order |

The backslash in the last row only escapes the table column, and the actual pattern is `database.*query|query.*database`.

Under the BM25 entry, a search is a natural language query, with room for up to 500 characters. A request about forecasts might therefore produce the pattern `weather` with the regex variant and a short descriptive phrase with the BM25 variant. Both searches run over the same four fields.